A manufacturer's workspace-cleanup service puts every failed job back on its queue. One project delete against Claude's Compliance API has looped all night, returning a 403 `permission_error` whose `error.details.error_code` is `organization_compliance_restricted`:

```text
One of the organizations your API key reaches has compliance settings that do not allow this kind of project to be deleted through the Compliance API, so this request cannot tell whether the project exists. Nothing was deleted.
```

This response applies to deletes of projects in the new projects experience and of their files. An organization that the key reaches does not allow such a project to be deleted through the Compliance API, and the key's permissions are not the reason.

The service should stop retrying when it sees this code. If the content has to be deleted, the team contacts its Anthropic representative.